`Tools` is a property name shared by two parameter classes in the Claude C# SDK, and its union type differs between them. On `MessageCreateParams`, the class for creating a message, tools use `ToolUnion`. On `MessageCountTokensParams`, the class for token counting, they use `MessageCountTokensTool`. Code that passes tools hears about the mismatch from the compiler whenever it matters.